**Diverging cache meters and how to report them**

Cache meters show how much prompt caching each setting received during a Claude API effort sweep, the replay of one request sample at several `output_config.effort` levels. Running each setting to completion in a stable order is meant to keep cache reads comparable. Where the meters nonetheless differ materially, input-side cost cannot be compared fairly between settings. The discrepancy is stated in the findings, and the reading of the sweep leans on output-side cost.